A front-end developer plans a polished sign-in card for a helpdesk agent: prefetch the link for a preview, hide the address behind a Continue button, and trust it because it ends in `amazonaws.com`.

Each of those steps is wrong for Claude Managed Agents on Amazon Bedrock (beta API). In an `agent.mcp_elicitation` request of `type: "url"`, an MCP server asks a person to open a link, and that server writes both the link and the message. The service checks the link's form and host, not the page it leads to. Every AWS account shares that host, so it shows neither who made the link nor where it leads. Both link and message are untrusted content.

The card should show the whole link and the `mcp_server_name`. Nothing should fetch or open the link until the person chooses to. It must open in a browser view that neither the application nor a model can read.